Before Claude can review how a portfolio performed, it needs performance and fundamental data on each position. Gathering that data is the first of three phases (Retrieve, Analyze, Create) in Claude Academy's portfolio performance review workflow. The example prompt names both the tickers and the provider: "Using FactSet, retrieve the following for my technology holdings (MSFT, AAPL)". FactSet is therefore where the holdings data comes from. Check two conditions first: the needed integrations must be enabled, and the provider may call for its own subscription or API key.